Sofia teaches a programming workshop, and a few students get stuck while signing in to Claude Code through their browsers. Each sees a slightly different message, and she wants to know whether she is facing one kind of problem or several unrelated ones.

These three Claude Code messages all fall under authentication errors:

```
The browser can't return the sign-in to Claude Code automatically
Couldn't start the local listener that receives the browser sign-in. Try again.
Failed to start OAuth callback server
```

Sofia can treat them as sign-in problems and troubleshoot them that way. The message about the local listener includes its own instruction, which is to try again. A different message, `Couldn't get an answer from the sign-in service`, points to network access requirements, so a student seeing that one needs a separate check.